The builder of `BetaManagedAgentsUserToolConfirmationEventParams`, a beta class in the package `com.anthropic.models.beta.sessions.events` of the Anthropic Java SDK, takes two values that settle a paused Claude Managed Agents tool call. `.toolUseId(...)` receives the `id()` of the tool-use event being answered. `.result(...)` receives the nested `Result.ALLOW` to permit the call or `Result.DENY` to refuse it.

```java
import com.anthropic.models.beta.sessions.events.BetaManagedAgentsUserToolConfirmationEventParams;

var call = event.asAgentToolUse();
var confirmation = BetaManagedAgentsUserToolConfirmationEventParams.builder()
    .toolUseId(call.id())
    .result(BetaManagedAgentsUserToolConfirmationEventParams.Result.ALLOW)
    .build();
```